Thirty minutes by default, and two hours at most: that is how long a background Bash or PowerShell command may run in Claude Code after the change released in 2.1.285 on September 29, 2026. Once the time is up the command is stopped and Claude receives a notification. The value that sets this limit is the `timeout` passed together with `run_in_background`.